**Lasting approvals for local Microsoft 365 connector write tools**

A lasting approval, available in Claude Desktop 20.12914.0 or later, lets a user approve one of the local Microsoft 365 connector's write tools for more than a single call. Eleven tools are excluded: `outlook_delete_event`, `outlook_respond_to_event`, `outlook_set_vacation`, and the eight send tools, which send or forward mail, create or update calendar events, and post Teams messages. Once such an approval exists, text that Claude reads, such as an email, can lead Claude to use the tool again with nobody asked.